# Setting Up the Caption Controller in the Zoom Meeting SDK for Windows

The Zoom plugin (`partner-built/zoom-plugin` in the GitHub repository anthropics/knowledge-work-plugins) includes a C++ example of closed captions and live transcription for the Windows Meeting SDK. Both features run through one interface, `IClosedCaptionController`, called the caption controller. Manual closed captions are typed by a person, while live transcription is automatic speech-to-text.

An app gets the controller from its `IMeetingService`. The call `GetMeetingClosedCaptionController()` returns an `IClosedCaptionController*`, and the example tests that pointer before going further. A null pointer produces an error message and ends initialization.

```cpp
g_captionController = meetingService->GetMeetingClosedCaptionController();
if (!g_captionController) {
    std::cerr << "Failed to get caption controller" << std::endl;
    return;
}
```

Caption events reach the app through a listener. The example constructs its own class, `ClosedCaptionControllerEventListener`, from two lambdas. The first is the transcription callback, which takes the text and a `speakerId`. The second is the manual caption callback, which takes the text and a `senderId`. `SetEvent` registers the listener, and the `SDKError` it returns is compared with `SDKERR_SUCCESS`.

```cpp
SDKError err = g_captionController->SetEvent(g_captionListener);
if (err != SDKERR_SUCCESS) {
    std::cerr << "Failed to set caption listener: " << err << std::endl;
    return;
}
```

Once the controller exists, it can report which features are available. The example's `checkTranscriptionFeatures()` function prints the result of seven checks, each under its own label:

| Method | Printed label |
|---|---|
| `IsCaptionsEnabled()` | Captions enabled |
| `IsLiveTranscriptionFeatureEnabled()` | Live transcription feature |
| `IsMeetingManualCaptionEnabled()` | Manual caption enabled |
| `IsMultiLanguageTranscriptionEnabled()` | Multi-language transcription |
| `IsReceiveSpokenLanguageContentEnabled()` | Receive spoken language |
| `IsRequestToStartLiveTranscriptionEnabled()` | Request to start enabled |
| `IsTextLiveTranslationEnabled()` | Text translation enabled |